**We use both `global` and `us`. I'm scripting the API call that enables data sharing for Claude Opus 5.6, so one request should cover the project, yes?**

You need two. On Claude Models on Google Cloud (Google managed), the `setPublisherModelConfig` request for `claude-opus-5-6` is sent for each location you use. In each one, set these fields:

- `publisherModelConfig.dataSharingEnabledProvider` to `ANTHROPIC`
- `updateMask` to `dataSharingEnabledProvider`

Omitting `updateMask` replaces your other settings for the model, such as logging. VPC Service Controls blocks data sharing by default, so a project under its protection needs a support case with Google Cloud to allow it.

Data sharing gives Anthropic access to your prompts to this model and its responses. Leave it off and contact your account team if you need zero data retention.